**`event_ids` can repeat across idle events (Claude Managed Agents, beta)**

`event_ids` is the array inside a `requires_action` stop reason that names the events an agent is blocked on, such as tool calls waiting for a custom tool result. In the Claude API's Managed Agents beta, the same id can appear in the `event_ids` of several `session.status_idle` events. A repeated id refers to the same call, so the client must execute each call only once, however many idle events list it.